Why would Claude Tag answer a Slack message that never @-mentioned it, in a channel configured to wait for mentions? The message may be in a thread that Claude is already part of, where it can reply unmentioned. Or the channel may be a code channel, one started from a parent channel, where Claude responds to a person's messages without needing a mention. Both cases are part of the reply mode `mention_only` (**Only when @-mentioned** in claude.ai) in the Claude Tag API, in beta for Claude Enterprise organizations only.